Four is the number to look for when checking that the tunnel connector is up in a local stack for MCP tunnels, a research preview feature of Claude Platform. In the quickstart, pipe `docker compose logs cloudflared` through `grep`, or through `Select-String` in PowerShell. A blank result in the first seconds after `docker compose up -d` calls for a rerun, since startup takes a moment. The phrase to filter on, which should match four lines, is `Registered tunnel connection`.